Claude Haiku 5.5 keeps 96.6% of its English score in both Arabic and Hindi, and 95.4% in Bengali. Claude Opus 5.6 also ties those first two languages, at 99.2%, with Bengali at 98.8%. For Claude Sonnet 5.6, Arabic is 98.7%, Hindi 98.8% and Bengali 98.0%, while Claude Fable 5.2 records 99.6%, 99.4% and 99.2% in the same order. Since every model is measured against its own English baseline, these zero-shot Global-MMLU figures don't show which model is better.